**Q: So an "always-on" agent isn't literally working around the clock? It only seems that way?**

Correct. In the guide "Building always-on agents" (November 13, 2026), William Hu writes that such an agent is not actually "always on" and that the phrase describes the user experience. The agent works in runs: it receives an event, completes its task, saves information about what happened, and goes back to sleep. Long stretches asleep, with no tokens spent, separate the runs. Hu explains where the impression comes from: "Each run is brief, but the cycle keeps going indefinitely, and that's what makes the agent feel like it's always on."